Which model should a brand-new project start on? The developer of a reef-aquarium care planner, which reasons over months of water-test logs, has no benchmarks yet and wants a sensible first pick.

The default Claude model is Claude Opus 5.6, the current Opus. Its 1M context window holds long logs, and it can write up to 128K output tokens. Thinking is always on, so there is no off switch to configure. The `effort` setting, which governs how hard the model works, defaults to `medium`. Pricing matches Claude Opus 5.5: $4 per million tokens (MTok) of input, $20 per MTok of output, and $0.20 per MTok for prompt-cache reads on this model.

One condition applies to every adopter. Claude Opus 5.6 requires 30-day data retention unless Anthropic has authorized the organization to use it with zero data retention.